**Reusing the work on a whole conversation**

Picture a thread sent to Claude on Amazon Bedrock: the user asks for a summary, the assistant supplies it, and the user writes again. Claude's processing of that full thread, assistant turn included, can be saved for follow-up requests. A single marker at the end of the third message is enough, because its reach extends back over the earlier messages and not just the one that holds it. This marker is prompt caching's cache point, the `cachePoint` part.